A landscaping firm wants its proposal tool to end each client consultation with an editable Word document, and the developer is unsure how many API steps to plan for. Claude Platform offers pre-built Agent Skills, which extend Claude with specialized expertise for tasks such as creating documents. The one for Word has the ID `docx`.

Plan for three parts:

1. Send a Messages API request that names the Skill in `container.skills` and enables the code execution tool in `tools`, which Skills require. Use a model that supports that tool, such as `claude-opus-5-6`.
2. Read the file ID out of the response, which includes a reference to the generated file.
3. Fetch the document with the Files API. In the Python SDK the call is `client.files.download(file_id=file_id)`.

The `pptx`, `xlsx` and `pdf` Skills follow the same sequence for slides, spreadsheets and PDFs.